Two files go untouched in an aquarium supply store's advice assistant. Claude passes over a mention of the fish compatibility chart, which matters a lot, and it has never opened a file on the store's history.

These match two patterns worth watching in Agent Skills, where `SKILL.md` holds the main instructions and Claude reads bundled files only as needed. A "missed connection" is a failure to follow a reference to an important file, and it suggests that the link might need to be more explicit or prominent. "Ignored content" is a bundled file that Claude never accesses, which might be poorly signaled in the main instructions or simply unnecessary.

The developer gives the chart its own clear line in `SKILL.md`:

```markdown
Before recommending tank mates, read reference/compatibility.md.
```

For the history file, she decides whether to signal it better or remove it, then watches Claude's usage again.